**Next Token Prediction: how generative AI writes an answer**

Claude Academy's AI Capabilities and Limitations course treats Next Token Prediction as the core mechanism of generative AI. The term refers to the way a model produces text: it writes an answer word by word, based on what tends to follow what.

A person who thinks of generative AI as a search engine has the wrong comparison in mind. The closer one is a vastly sophisticated autocomplete, or "autocomplete at scale." This single property accounts for two results that can seem unrelated. It gives generative AI its fluency, and it also gives it hallucination, meaning fabricated content. The process that makes an answer read well is the same process that can make details up.

The mechanism works best in what the course calls the capability zone. Tasks in this zone resemble patterns that the model has seen many times. Summarizing a text, reformatting material and explaining a common concept are typical members. Output on such tasks tends to be smooth, confident and largely accurate.

Not every task sits in that zone, so the course places tasks along a continuum. One end is the well-worn path of familiar patterns, and the other end is novel territory. A request to explain a popular, well-documented idea lies near the well-worn end, while a request on a sparsely covered subject lies toward the novel end. Locating a task on this continuum is one of the skills that the course's Next Token Prediction lesson sets out to teach.